"Never write to a file that was modified after Claude's most recent read" is an invariant that a developer may want in a Claude API agent. Running edits through a bash tool leaves no way to enforce it. Giving the action its own `edit` tool does, since that tool can refuse the write when the file has changed. This safeguard is known as a staleness check.